Students with decoding gaps who get phonics intervention separately still need a way into the grade-level text. Permission to hear it read aloud or to read with a partner can act as that access bridge, though it does not replace the intervention itself. The permission stays on the teacher's side and is kept out of the student worksheet. On these terms it is an acceptable below-level scaffold in the ELA (English language arts) reference of Anthropic's `k12-lesson-differentiation` skill.